Earlier demand correspondence in a matter file sets the register for a new letter, so Claude is directed to read it where it exists and not to assume. Two things it asks the user are the signer (the user, the client, the general counsel or instructed solicitor/counsel) and the tone, picked from measured, assertive or aggressive according to the relationship, the sum at stake and the likelihood of litigation. These instructions sit in the posture step of demand-intake, a skill in Anthropic's claude-for-legal litigation-legal plugin.